**`include_archived` when listing memory stores**

`include_archived` controls whether archived stores appear when listing Claude Managed Agents memory stores (beta), the resources that keep agent memory across sessions. The list covers the stores in the workspace and omits archived ones by default. Setting the parameter to `true` brings them in. Java and PHP spell it `includeArchived`, while C# and Go use `IncludeArchived`. In Python, each returned store exposes `id`, `name`, and `archived_at`:

```python
for memory_store in client.beta.memory_stores.list(include_archived=True):
    print(memory_store.id, memory_store.name, memory_store.archived_at)
```